**The Custom schedule option and its cron rules**

**Custom** runs a Claude Code Desktop local scheduled task on a cron expression that you type in, evaluated in your local time. This expression means 9:00 AM each day:

```
0 9 * * *
```

Three rules apply. Months and days of the week must be numbers, since names aren't accepted. Sunday is written `0`, not `7`. Any expression that would run more often than once per hour is rejected by the form.